The Tech Innovation theme, defined in the theme-factory skill of Anthropic's anthropics/skills repository, specifies one typeface for headers and one for body text. Headers are set in DejaVu Sans Bold. Body text is set in DejaVu Sans. These two entries are everything listed under the Typography heading of the theme's file, `skills/theme-factory/themes/tech-innovation.md`.